Two attempts at `high` effort, the second limited to tasks that failed the first, scored about as well with Claude Opus 5.5 on the SWE-bench Pro subset as a cheaper first pass followed by `high` retries, and they cost more. The comparison shows that the retry itself supplies most of the small gain in tasks solved. A team should therefore justify re-running failures at higher effort by the money it saves and not by the improved score.